**Going back to finished work in a thread**

Finished work in a Cowork project can be picked up again in two ways: the user reopens the thread through the thread's menu, or something new arrives and the thread opens with no action from the user. Either way, the thread had been marked as resolved, which Claude does when the work in it is complete. This concerns Claude Desktop deployments that use the organization's own model provider with the project coordinator turned on, since those give a project its threads.